Number keys stopped choosing a style or a theme in Claude Code 2.1.286. That release also kept the theme preview from being pushed off screen by presenting themes as a scrolling list sized to the terminal, and it made the style list start on whichever style is in use rather than on Default. The two screens affected are the theme picker and the output style picker.